Claude Whiteboards supports running a retro, a team's look back at its work, on a board shared with Claude. Each participant adds their notes to the board. Anthropic's November 10, 2026 changelog entry for the beta says Claude can then do two things with those notes: group them by theme, and draft action items for each person.